The ski season is over, and a resort's developer wants `#lift-ops` taken out of Claude Tag. Nobody ever switched Claude on in that particular channel, yet the request comes back `400` with `slack_channel_enabled` and the channel is still there.

In the Claude Tag API (beta, Claude Enterprise organizations only), removing a channel usually needs Claude off. The check covers both the channel's own setting and an inherited one, so a channel that merely inherits "on" is refused and nothing is removed. The fix is to turn Claude off on `#lift-ops` itself, not on its workspace, and then send the removal again.

One group of organizations is exempt. An organization with a restricted compliance configuration, such as zero data retention, can't turn Claude off through the API. Its removal request takes the channel out even while Claude is on.